**Runbook: keeping a nightly Claude usage job alive after its owner changes teams**

A scheduled job at a Claude Console organization pulls token usage from the legacy Usage and Cost API each night. Its owner is moving on, and the new maintainer has to know what the job is for and which credentials it can use.

**What depends on the job.** Engineering reads the precise token counts and usage patterns, so that it doesn't rely solely on the token counts in responses. An alerting rule watches product performance. A capacity review uses the data for rate limit optimization, tuning prompt caching and specific prompts to use allocated capacity efficiently.

**The call**, in cURL, groups daily usage by model:

```bash
curl "https://api.anthropic.com/v1/organizations/usage_report/messages?\
starting_at=2025-01-01T00:00:00Z&\
ending_at=2025-01-08T00:00:00Z&\
group_by[]=model&\
bucket_width=1d" \
  -H "anthropic-version: 2026-10-21" \
  -H "x-api-key: $ANTHROPIC_ADMIN_KEY"
```

**Replacing the credential.** The endpoint is part of the Admin API, so the job needs an Admin API credential.

| Credential | Accepted? |
| --- | --- |
| Console Admin API key (`sk-ant-admin01-...`) | Yes |
| Access token with the `org:admin` scope | Yes |
| Personal or service account key scoped to the organization | Yes |
| Workspace key, or any key scoped to a single workspace | No |

A personal key has the permissions of its user, and a service account key has those of its service account. Before switching the job to either kind, the maintainer checks both the key's scope and the permissions of the identity behind it.

**If the job is rewritten.** New integrations should use the Usage and Cost Analytics API (beta).